**Q: My manager wants to see one person's Zoom meetings over a date range, not totals for everyone. Which call gives me that?**

Use `GET https://api.zoom.us/v2/report/users/{userId}/meetings`, which returns user-level meeting activity. The usage-reporting guide in the partner-built Zoom plugin, in Anthropic's `knowledge-work-plugins` repository, passes the date range as `from` and `to`, sets `page_size: 300`, and reads the `meetings` array from the response. The guide lists an admin or owner account and the `report:read` scope as prerequisites.

```javascript
async function getUserActivity(userId, fromDate, toDate) {
  const response = await axios.get(
    `https://api.zoom.us/v2/report/users/${userId}/meetings`,
    {
      params: { from: fromDate, to: toDate, page_size: 300 },
      headers: { 'Authorization': `Bearer ${accessToken}` }
    }
  );
  
  return response.data.meetings;
}
```